Instructions written for older models can sit in three places in a shared agent: the system prompt, the skills and the tool descriptions. To have them flagged and receive a proposed diff, Step 5 (Upkeep) of Anthropic's single-agent-loop-kit directs users to run one command across all three, and notes that individual teams are free to point it at the skills they own as well. That command is:

```
/claude-api prompt-audit
```